**Q: If Westlaw turns up almost nothing, `/demand-draft` is supposed to stop and ask me instead of filling in from memory. True?**

True. The "no silent supplement" rule in this skill from Anthropic's litigation-legal plugin applies when the configured legal research tool returns few or no results for an authority the draft needs. Claude is told to report what was found and stop, and not to fill the gap from web search or model knowledge without asking. It offers four options:

1. Broaden the search query.
2. Try a different research tool.
3. Search the web, with results tagged `[web search — verify]` and checked against a primary source before relying on them.
4. Leave the `[CITE:___]` placeholder and stop.

A lawyer, not the skill, decides whether to accept lower-confidence sources.